**Amazon Bedrock (bedrock-runtime): how and where compaction works**

Amazon Bedrock (bedrock-runtime) provides on-demand compaction, Claude's application-requested conversation summary, in beta through the InvokeModel API. The `compact-2026-09-04` beta is sent in the request body.

| Family | Listed |
| --- | --- |
| Claude Fable | 5, 5.1, 5.2 |
| Claude Mythos | 5.1, 5.2 |
| Claude Opus | 4.6, 4.7, 4.8, 5, 5.5, 5.6 |
| Claude Sonnet | 4.6, 5, 5.5, 5.6 |
| Claude Haiku | 5.5 |

Claude Mythos 5 and Claude Mythos Preview are not listed.